A breaking change, for Model Context Protocol (MCP) extensions, is any modification that would cause existing implementations to fail or to behave incorrectly. The definition includes removing or renaming fields, changing field types, altering the semantics of existing behavior, and adding new required fields. A new optional field is treated differently: it counts as an additive change, the kind that Beta extensions should prefer.